**Serif or sans-serif replies on Claude for iOS**

*On iOS, I'd like Claude's answers in a different typeface. I looked for the "Match interface" option a friend mentioned and I'm not finding it. What are my choices?*

In the refreshed look on Claude for iOS, the setting "Response font" gives you two choices: "Anthropic Sans" and "Anthropic Serif." To reach it, open the side menu and tap the gear (or your initials or photo) to bring up Settings. Tap "Appearance," tap "Response font," and pick one of the two. If Appearance isn't shown in your Settings, look on the main Settings list, where "Response font" appears directly.